`claude-haiku-4-5-20251001` is the Claude API model ID of Claude Haiku 4.5, the previous Haiku model. The Opus and Sonnet families have previous models too: `claude-opus-5-5` is Claude Opus 5.5, and `claude-sonnet-5-5` is Claude Sonnet 5.5. Of these three IDs, only the Haiku 4.5 ID has a numeric suffix after the version. The newer models in the same families are Claude Opus 5.6, Claude Sonnet 5.6 and Claude Haiku 5.5.